**Why a tiny edit can invalidate a Claude prompt cache**

Suppose a developer caches a long system prompt in the Claude API, then alters a single word in its opening line. The cached content after that word is invalidated, although none of it was touched. The size of the edit does not matter, since one differing byte is enough. This happens because Claude's prompt caching works as a prefix match on the leading part of the prompt.